Some requests stay in Anthropic's storage and out of the in-house reviewers' reach even in an Enterprise Frontier Safeguards workspace on Claude Platform, where an organization otherwise does its own review. Anthropic holds them whether its own review step, Anthropic Human Review, is on or off. Organizations without a Legacy Zero Data Retention (ZDR) arrangement may still send them with the review off. These are the batches submitted through the Batch API.